A support engineer at an online retailer is about to add the incident.io plugin to Claude and has a practical worry. Will he need to find and set up a separate connection to incident.io first, and how will Claude be allowed into his company's account?

According to the plugin's listing in the Claude marketplace, no separate server has to be tracked down, because the plugin bundles the official incident.io MCP server. An MCP server is a connector that gives an agent access to an outside service's tools. Authentication uses OAuth, a sign-in flow in which a user authorizes access to an account, and it happens on first use. The engineer should therefore expect that authorization step the first time the bundled incident.io MCP server is used.